**Keeping Claude's reviews without Claude's approval**

A team may want automatic Code Reviews to continue on its GitHub pull requests while Claude posts no approval and classifiers have no effect on the requirement. Each goal maps to one part of a Claude Approvals rule. Withholding the approval comes from `claude: comments`, retaining the reviews comes from `advisory: [claude/code_review]`, and independence from any classifier's answer comes from writing the rule with neither `if` nor `override`. The two lines that are written out look like this inside a rule:

```yaml
    verdict:
      claude: comments
      seats: [{ count: 1, from: [humans, "!pr/authors"] }]
    advisory: [claude/code_review]
```